External Agents is a feature of Notion, the collaborative AI workspace, through which customers create Claude agents and use them inside Notion. The company built it on Claude Managed Agents, which is Anthropic's suite of composable APIs for building and deploying agents at scale. Eric Liu, a product manager at Notion, spoke with Anthropic after the launch about what Managed Agents handled for the feature and what had surprised him.